**Questions About History: How Far Back the Compliance API Activity Feed Reaches**

*We enabled the Compliance API in March. Can we pull activity from January?*

In general, no. Recording starts when the Compliance API is first enabled for your organization, and Anthropic does not backfill activity from before that point. A query for January would find no ordinary activities, because none were recorded.

*Then why do a few records in our feed predate enablement?*

Check whether your organization is enrolled in Access Transparency. For enrolled organizations, Access Transparency events are recorded even while the Compliance API is off, so the Activity Feed can hold some that are older than the enablement date. A loader should accept such records and not reject them as corrupt.

*Once something is recorded, how long does it stay available?*

Activities are retained for 6 years.

*And at the recent end, how soon can we see a new event?*

An activity becomes queryable within 1 minute of occurring. Security posture activities are the exception, and they can take longer than 1 minute to show up.

*What credential does a history load need?*

Use a Compliance Access Key or an Admin API key that carries the `read:compliance_activities` scope. Either key type works for the Activity Feed, provided that it has that scope.

*Can we fetch months of records in one call?*

Only if they fit on one page. The `limit` parameter sets the page size, and its maximum is 5,000, so a large load takes many requests. Cursor values link one page to the next. They are opaque strings: store them and send them back unchanged, and never parse them for a timestamp or a sequence number.